**Q: I assumed any spreadsheet from Claude would be a bare grid of text that I'd have to format myself. Is that right?**

That assumption sells it short. When you ask Claude for a spreadsheet tracker, you can request the elements a professional workbook has: working formulas, color-coded cells, clear sections, frozen headers and sortable columns. You can also set the visual style by describing the typography and color you want. A request might say the sheet should look editorial and refined, like a data visualization piece from a boutique design studio and not a filled-in Excel template. Put these wishes in your prompt along with the data you need. To see the formulas and formatting, open the downloaded file, because the chat preview shows only basic structure.